**One model, two IDs on Google Cloud**

`claude-haiku-4-5-20251001` is a Claude API ID for a model earlier than Claude 4.6. How you write it depends on the Google Cloud offering:

| Offering | ID |
| --- | --- |
| Claude Models on Google Cloud (Anthropic managed) | `claude-haiku-4-5-20251001` |
| Claude Models on Google Cloud (Google managed) | `claude-haiku-4-5@20251001` |

The Google managed form swaps the hyphen before the snapshot date for `@`. Claude 4.6 and later models need no such change: both offerings use their Claude API IDs.